**Why the Delete option is missing on a Claude project**

A user who looks for "Delete" on a Claude project and can't find it should check whether that project has been archived. Claude offers no way to remove a project in that state. The fix has a required order: make the project active again, then delete it. The first step, which makes the delete option visible, is called unarchiving.